# Worked example: upgrading three Windows 10 laptops that run Claude Desktop on 3P

An IT team will upgrade three laptops in place from Windows 10 version 21H2 to Windows 11. Each runs Claude Desktop on third-party (3P) from the MSIX installer. The package cache folder is `%LOCALAPPDATA%\Packages\Claude_pzs8sxrjxfjjc\LocalCache\`, and on Windows versions before Windows 11 (build 22000) the application-data directory can be its `Local\Claude-3p\` subfolder.

**Laptop A** has data in `Local\Claude-3p\` from before an update to Claude Desktop 7.37095.0. The update didn't relocate it, because data already in the `Packages` folder stays there.

**Laptop B** belongs to a user who had no data when 7.37095.0 first ran, on a package that isn't the Microsoft Store one. The app created `%LOCALAPPDATA%\Claude-3p\`, as 7.37095.0 or later does on Windows 10 version 21H2 or later and on Windows Server 2022, provided endpoint security software doesn't block the program that creates it.

**Laptop C** uses the Microsoft Store package, which is excluded from that behavior, so its data can be in the package folder.

After the upgrade, the app uses `%LOCALAPPDATA%\Claude-3p\` and no longer reads `Local\Claude-3p\` in the package cache. The users of A and C can therefore find earlier chats, tasks, and settings missing, although the data can still be in the old folder. The team backs up every user's data before upgrading.

A technician suggests resetting the package if chats disappear. A reset or uninstall can delete data in `Local\Claude-3p\` and in `Roaming\Claude-3p\` (which can hold data from versions earlier than 1.5186.0), so a backup comes first. Data at `%LOCALAPPDATA%\Claude-3p\`, sign-ins included, remains.